Whole repair manuals go into the prompt of a maintenance assistant for farm machinery. Its developer is adding retries on a second model after refusals and asks which of the two calls should carry the header `context-1m-2025-08-07`, which the config file still lists.

On models whose context window is 1M tokens, neither call should. That beta has no effect on those models. The retries use fallback credit, a Claude Platform beta (`fallback-credit-2026-07-01`) that avoids paying twice to cache the conversation when a refused request moves to another model. A credit token redeems only when both requests send the same betas, apart from a few exempt ones, and `context-1m-2025-08-07` isn't among them. Sending it on one call alone creates a mismatch for no benefit. The fix is to remove it from the request that might be refused and from the retry.